**Our permissions dashboard reads groups and roles from Anthropic's Admin API. Since we moved to version 2026-10-21, the role list on each group is missing and role names come up blank. What changed?**

Claude API version `2026-10-21` drops one field from each of those two RBAC (role-based access control) objects in the Admin API:

- RBAC groups no longer return `roles`. Read `role_ids` instead.
- RBAC roles no longer return `name`. Read `display_name` instead.

That accounts for both symptoms: the dashboard is looking up keys that the responses no longer contain. Update the group code to use `role_ids` and the role code to use `display_name` for requests sent with `anthropic-version: 2026-10-21`.